`fromEnv()` on an Anthropic Java SDK v3 client builder takes no credential from the environment or from a profile on disk once `apiKey`, `authToken` or `configurationProvider` is set on that builder. It makes no difference whether `fromEnv()` is called before or after the credential is set. In v2, a key or token discovered by `fromEnv()` could go to the Claude API in addition to the one set in code, or in place of it.